Once `ant auth login` has completed, the Claude SDK and the `ant` CLI both use the resulting credentials automatically. A Python script for Claude Managed Agents (beta) can then build its client with no arguments:

```python
from anthropic import Anthropic

client = Anthropic()
```

One exception applies: automatic use of the signed-in credentials holds only while the `ANTHROPIC_API_KEY` environment variable is not set.